**How emails, events, and files retrieved by Claude are protected**

While it moves and while it is stored, the email, calendar, and document data that Claude pulls from a connected Google account is encrypted. This protection in transit and at rest applies to Claude's Google Workspace connectors, the Gmail, Google Calendar, and Google Drive integrations available to all users on Claude and Claude Desktop.